**Setting up a standing responsibility in Claude Tag**

A standing responsibility in Claude Tag, an ongoing job Claude does on its own in a channel, is set up in stages. First, document the standard process. Next, give it to Claude with automatic replies on, the setting that lets Claude respond without an @-mention; Claude saves the job to the channel's notes. Once the job works as wanted, add it to the channel's instructions from the Configure link, because instructions outrank memory.